`client.messages().count_tokens(...)` counts tokens in Anthropic's beta Rust SDK for the Claude API. Its argument is a `MessageCountTokensParams`, which can be derived from message params that already exist. In the example, `params` is a `MessageCreateParams` value, and the conversion takes a reference to it.

```rust
let count = client
    .messages()
    .count_tokens(MessageCountTokensParams::from(&params))
    .await?;
```